A sales operations manager switches off all permission prompts in Cowork so that Claude can update records on his computer without interruption. A new task still stops and asks before one particular connector action.

His organization has set a policy on that tool. Claude Desktop v2.16120.0, released 2026-09-29, changed organization tool policies in Cowork tasks that run on the user's computer. A connector tool set to "Restrict to Ask" now asks for approval, including in "Skip all approvals" mode. This applied to newly started tasks only. To continue, he approves the prompt when it appears. The release also changed file tools: an ask policy on a file tool now shows an approval prompt instead of refusing the call, so he can allow the action.